The organization-level base URL of Claude Models on Google Cloud (Anthropic managed) is one of two routes for creating user profiles, the records whose IDs attribute requests to end customers. The other route is the latest version of that platform's SDK client. Either way, the profiles are created in your own organization on the platform, and you authenticate with Google Cloud credentials instead of an API key. Nothing needs to be linked first as long as this organization is the one creating the profiles.